No surprise charge reaches your organization when a linked customer turns out to be unable to pay. Under Linked billing (beta), a Claude API request that you direct to the customer's bill is either billed to that customer or refused outright, with no third path in which you pay instead. Your error handling therefore has to deal with refusals. For requests to `/v1/messages`, the code that explains a refusal sits in the field `error.details.error_code`.